Kwame administers laptops for a retail company's engineering group. The group has one internal search service reachable over HTTP at `https://search.example.com/mcp`, and his manager wants every Claude Code user to have it under the name `search`.

He adds the `managedMcpServers` key to `managed-settings.json`, his organization's managed settings file:

```json
{
  "managedMcpServers": {
    "search": {
      "type": "http",
      "url": "https://search.example.com/mcp"
    }
  }
}
```

The inner key `search` is the MCP server's name, `type` marks it as an HTTP server, and `url` has to be an `https://` address. The laptops need Claude Code v2.1.259 or later. Engineers can turn the server off, but they can't edit or remove it. The same block in user, project or local settings is ignored with a warning, and the key isn't read in the Claude Desktop app's Cowork sessions or in its Code tab on a third-party deployment.